No access to your Kubernetes API server's configuration? Your platform team can tell you how the cluster's issuer setting is configured, which is a prerequisite for Workload Identity Federation (WIF) with the Claude API. On most distributions there is nothing to change, since the setting comes with a default, and a kubeadm cluster will usually show `https://kubernetes.default.svc.cluster.local`. The kube-apiserver flag to ask the team about is `--service-account-issuer`.